**The `next` argument decides what a mod hook does**

`next` is the argument through which a Claude Code mod hook, a function that handles a named event, calls the following handler. The hook sits between the event and whatever Claude Code would do about it, and its use of `next` selects one of three roles. Returning `next(e)` with the event `e` unchanged observes the event. Calling `next` with a modified copy rewrites it. Returning a result without calling `next` answers it.

```javascript
return next(e)                              // observe
return next({ ...e, text: e.text.trim() })  // rewrite a prompt.submit event
return { deny: 'Use the file tools.' }      // answer a tool.call event
```